To pick out a group such as subscribers with no engagement in 90 days, a Claude user can describe the group in plain language and see a preview that includes an estimate of its size. Saving happens after the user gives approval. This segment building is part of the Campaign Monitor plugin for Claude, which also displays the user's lists, their custom fields and the available segmentation options.